# Worked Example: Scoping a Reconnection Proposal for MCP

An engineer runs a remote Model Context Protocol (MCP) server and sees connections drop during long-running Tasks. She drafts a four-part idea and checks each part against the charter of the MCP Transports Working Group (WG).

**Part 1: resume after a dropped connection.** Reconnection and resumption are named under the group's scalability and reliability work. The same area holds transport-level connection management, resource efficiency, multiplexing, load distribution, error handling, and a binding's delivery and ordering guarantees. This part is in scope.

**Part 2: stop relying on a transport session.** This falls under transport-adjacent protocol architecture, the protocol-wide message-flow concerns that scalable, interoperable bindings require. Request association, per-request metadata, stateless operation, and migration from legacy initialization and transport-session models all belong there, so this part is also in scope.

**Part 3: change how durable execution works for a Task.** Ownership here lies elsewhere. The Tasks and Events WG owns Tasks and durable execution, along with event callbacks, subscriptions, and application-level delivery semantics. Transports owns only binding-specific carriage and guarantees. Her idea does depend on stateless operation and request association, two of the points where the groups coordinate; multi-round-trip requests and binding behavior are the others.

**Part 4: edit the specification.** If her change is additive, it needs WG consensus followed by Core Maintainer approval. If it is breaking or fundamental, wider review is required as well. Asking Transports to take over Part 3 would be a scope expansion, which requires Core Maintainer approval.

She brings Parts 1 and 2 to Transports and raises Part 3 with the Tasks and Events WG.